**Do deny rules work in Claude Code's `bypassPermissions` mode?**

*If I switch Claude Code to bypass mode, do my deny rules get thrown out too? I've got a few things I never want it to run, and I'd rather not find out the hard way.*

Your `deny` rules stay in force. With `permissions.defaultMode` set to `"bypassPermissions"`, Claude Code runs everything with no prompts, but permission rules are applied on top of whichever mode is active. A call that matches a `deny` rule is blocked in every mode, and `bypassPermissions` is no exception.

If you set this value, put it in `~/.claude/settings.json`. Since Claude Code v2.1.257, `bypassPermissions` doesn't take effect from project or local settings files, and cloud sessions don't honor it from this key.